**My permission tool definitely approved the call, but Claude Code didn't run it and said the permission prompt tool returned an invalid result. Why would an approval be ignored?**

Claude Code couldn't read the answer. The error is:

```text
Permission prompt tool returned an invalid result. Expected a single text block param with type="text" and a string text value.
```

It refers to the tool you passed to `--permission-prompt-tool`, which answers whether a waiting tool call may proceed. When that tool's answer is unreadable, the waiting call doesn't run, even if the answer allowed it. Fix the shape of the response: return one text block whose text is `{"behavior": "allow"}` or `{"behavior": "deny", "message": "<reason>"}`, and return no `structuredContent`.